The Model Context Protocol (MCP) is easiest to appreciate by looking at an app built without it. Take a chat interface where users ask Claude about their GitHub data, for example "What open pull requests are there across all my repositories?" With no MCP, the developer must create a tool for every GitHub operation the app supports, such as `get_repos` or `search_issues`. Each of those tools needs its own schema and its own function on the developer's server.